**Deny list for locking down external keys**

*What exactly do I deny so a role can't write anything under `/v1/organizations/external_keys` on Claude Platform on AWS?*

Deny these three actions by name:

```text
aws-external-anthropic:RegisterKey
aws-external-anthropic:UpdateKey
aws-external-anthropic:DisableKey
```

Together they cover every write route for customer-managed encryption key (CMEK) registrations, your organization's record of registered AWS KMS key ARNs. A deny on `Create*`, `Update*`, and `Delete*` is not enough. Those wildcards don't match `RegisterKey` or `DisableKey`, so a role that is granted those two actions could still add and remove registrations. The external key actions are account-scoped, so the statement should use `Resource: "*"` rather than a workspace ARN.